**GitHub Actions plus Anthropic Terraform provider: is there an example?**

There is, and it is called `federated-ci`. You will find it among the organization examples of the `anthropics/terraform-provider-anthropic` repository, at `examples/organization/federated-ci/`. The configuration creates two things: a workspace, and a service account that GitHub Actions workflows can act as. To run it you need an `org:admin` profile, which is the only credential listed for this example. That differs from the organization `quickstart` example, which accepts an Admin API key as an alternative to the profile.